Archiving a thread in a Claude Managed Agents multiagent session (beta) requires that the thread be idle. The `requires_action` state counts as idle, so a thread parked on a pending tool call can be archived directly with no prior step. Only a thread that is running needs a `user.interrupt` first. Threads of a dynamic workflow run that is still open are the exception and can't be archived.